Building an agent used to mean spending development cycles on several jobs: setting up secure infrastructure, managing state, handling permissioning, and reworking the agent loops each time a model was upgraded. Anthropic, describing a session at Code w/ Claude 2026, groups these four jobs into one layer and says developers can now have it handled for them. The product that handles it, according to Anthropic, is Managed Agents on the Claude Platform.